**Query redaction and unencoded queries**

Query redaction, turned on with `SELF_HOSTED_AGENT_PROXY_REDACT_QUERY_KEYS`, masks listed query values in the checks Claude Code's self-hosted Agent Proxy sends to Anthropic, and it makes the proxy reject certain queries. With it on, the proxy answers 400 to a query that has a raw `;` or `#` beside a listed parameter, so have your tools send those characters as `%3B` and `%23`. The proxy also answers 400 to a broken percent escape in any parameter's name or in a listed parameter's value.